An event organizer has explored a generative artwork and found a few versions that she wants her committee to look at first, ideally next to each other. Anthropic's algorithmic-art skill (in the anthropics/skills repository) gives Claude two additions for the case where a user wants specific variations highlighted. The first is seed presets: buttons tied to particular seeds, the numbers that determine each variation. The skill's examples of button labels are "Variation 1: Seed 42" and "Variation 2: Seed 127". The second is a "Gallery Mode" that shows thumbnails of multiple seeds side by side. Both go within the same single HTML artifact, so the organizer still has one file. These additions sit on top of the prev, next and random buttons that the artifact includes by default.